SDK middleware, used with Claude Managed Agents, covers the requests that your own Anthropic SDK client sends to the Managed Agents API. Middleware is code registered on the client that can inspect or replace an outgoing request and the returning response. Its reach stops there. While an agent runs its loop, the agent calls the model, and those calls never travel through your middleware, so it can't log or change them. Middleware support for Managed Agents is in beta, for all models, on the Claude API, Claude Platform on AWS, and Claude Models on Google Cloud (Anthropic managed).